**Case walkthrough: auditing an inherited spreadsheet with Claude for Google Workspace**

Marco takes over a Google Sheets budget that someone else built, and some rows on its Summary tab show #N/A. His account already has Claude for Google Workspace, the sidebar extension in beta for Pro, Max, Ultra, Team, and Enterprise plans.

He opens it through Extensions > Claude > "Open Claude." Since this is his first time, Google lists the permissions Claude needs, and he reviews them and clicks "Allow." He signs in with his Claude account in the sidebar. Enabling connectors is optional; the ones his organization has already set up in Claude can be used from the sidebar, but this job involves only the open sheet, so he skips them.

Marco begins with questions, which Claude can answer without editing. He asks "What does column F calculate?" and "What changed between the Q2 and Q3 tabs?" The answers cite where they came from.

Next he selects the failing cells, since a selection of cells points Claude at one part of the file. He states the result he wants and leaves the method to Claude, which is how the extension works best: "Find why the VLOOKUP in the Summary tab returns #N/A for some rows and fix it."

The fix is made in the spreadsheet itself. Under File, Version history, Google lists the change with Marco's name on it, like any edit of his own. If he dislikes the most recent change, Undo reverses it. To back out more than that, he restores an earlier version from version history.